A data analyst at a travel company is asked to pull campaign figures through Claude. Before she starts, she wants to see whether the marketing add-on offers anything for finding out which data sources, accounts and fields exist, along with something for running the queries themselves.

Supermetrics Marketing Analytics, a plugin in the Claude marketplace, lists its tools by name, and several match what she is after. Three carry "discovery" in their names: `data_source_discovery`, `accounts_discovery` and `field_discovery`. Two are named for queries: `data_query` and `get_async_query_results`. One is named for a single platform, `instagram_insights`, and Instagram is among the platforms the listing says the plugin supports. The same listing says users can query data and analyze performance across 200+ platforms.